**Q: Exit code 2 from `runner-scaffold.mjs` on a fresh copy (Claude API skill eval). Can the AI agent just clear it and carry on?**

It shouldn't. Exit code 2 on the first run comes from the harness-integrity gate, a built-in check that records a sha (a hash) of the runner and related files so that changes can be detected. The scaffold keeps exiting 2 until it has been run once with `--approve-harness`. That flag belongs to the human user, and the agent building the eval must leave it alone. The correct sequence is that the agent stops and tells you, and you run the scaffold with `--approve-harness` yourself, using `node` or `bun`. Nothing is broken in your `loadCases`, `runCase` or `gradeCase` code just because this exit appeared.